The Nordic UART Service, the de-facto standard for serial over Bluetooth LE, is the transport of the Hardware Buddy BLE Protocol spoken by the Claude desktop apps. It uses one service UUID and two characteristics. RX carries data from desktop to device by write, and TX carries data from device to desktop by notify.

| | UUID |
| --- | --- |
| Service | `6e400001-b5a3-f393-e0a9-e50e24dcca9e` |
| RX (desktop → device, write) | `6e400002-b5a3-f393-e0a9-e50e24dcca9e` |
| TX (device → desktop, notify) | `6e400003-b5a3-f393-e0a9-e50e24dcca9e` |